Two retries is the Anthropic Ruby SDK's default, and you can change that number client-wide or for a single Claude API call. To allow five retries on one request, pass the setting in `request_options`, as below. To switch retrying off everywhere, build the client with `Anthropic::Client.new(max_retries: 0)`. The option in both places is `max_retries`.

```ruby
anthropic = Anthropic::Client.new
anthropic.messages.create(
  max_tokens: 1024,
  messages: [{role: "user", content: "Hello, Claude"}],
  model: :"claude-opus-5-6",
  request_options: {max_retries: 5}
)
```